Two phrases in the Claude Cowork week-ahead prompt shape its output. "Flag the three I most need to prep for" makes Claude commit to a priority call instead of giving every meeting equal weight. "Write it all to a single week-ahead doc" produces one document that can be read from top to bottom on Sunday, which saves clicking through a folder of files.